The commerce-evals skill (commerce-builder plugin, anthropics/commerce-agents) treats agent memory as three cases. In the first, a remark worth keeping is written. In the second, an identifier or excluded content is refused, with nothing stored and no error shown to the person. In the third, a stored fact changes the next session's pick. That third case uses a query whose results contain both the item the fact favors and the one it rules out, and the author runs the search before writing it.